**Q: If I paste a PR link into Claude Code's agent view, won't it spin up a second session on a pull request that one is already handling?**

It won't. In agent view (`claude agents`, currently a research preview), a pull or merge request number such as `#1234`, or that request's URL, acts as a filter in the dispatch input and shows the background session working on it. When such a session exists, Claude Code selects its row instead of dispatching a new session.

Other links are matched differently. A URL that isn't a pull or merge request filters the list to the session whose first prompt contained that URL, which helps when you remember the link you started a task with but not the session's name.